A data team lead, Oluwaseun, has one nightly job that touches both a staging workspace and a production workspace. Its access rule is enabled for both, so he plans to fetch one token at the start and use it everywhere.

That plan does not match how a Claude API federation rule works. A federation rule binds an external OIDC identity to Anthropic and mints an OAuth access token, and each minted token is scoped to a single workspace where the rule is enabled. When a rule is enabled for more than one workspace, the caller chooses which at exchange time. A token his job obtains for staging covers staging alone, so the production work needs an exchange in which production is chosen.

If the rule is enabled through `workspace_ids` or `applies_to_all_workspaces`, its target service account must also be a member of the chosen workspace.